**Keeping a server reachable from Cowork after January 4, 2027**

To keep a server reachable from the shell commands Claude runs in a Cowork task, find out whether it offers only finite field Diffie-Hellman key exchange or DSA keys, and update it if so. Connections to servers with that outdated encryption might fail beginning January 4, 2027. Azure DevOps and AWS CodeCommit repositories fall outside this approach, since switching from SSH remotes to `https://` URLs covers them. Checking and updating is the route for other servers, such as SSH, SFTP and HTTPS servers.